Running old and new side by side is allowed while you adopt Claude Models on Google Cloud (Anthropic managed). Your existing Anthropic organization can keep answering requests, under its current billing, at the same time as the new organization handles the workloads already moved. Look up the new offering's rate limits ahead of sending it production traffic. Because the two organizations are independent, the cutover follows whatever schedule you set.